**What to set up again after Claude Desktop moves to Claude Enterprise: connectors and plugins**

Remote connectors and plugins that a user didn't upload don't carry over from a cloud provider setup of Claude Desktop to Claude Enterprise, so they need fresh setup. Marketplaces are split. One added over HTTPS from github.com, gitlab.com, bitbucket.org, or a GitHub Enterprise host connected to Claude by the organization does migrate, once the skills settings are turned on and as long as Claude can reach its repository; any other marketplace must be added again. From a migrated marketplace, the user still installs each wanted plugin, using **Customize > Plugins** or **Plugins**, depending on the sidebar.